A backend engineer bookmarked a folder of example code for running agent work on her company's own machines. When she returns to it, she finds only a short notice and wonders where the code went.

The folder was `managed_agents/self_hosted_sandboxes` in the anthropics/claude-cookbooks repository. It held the self-hosted sandboxes examples for Claude Managed Agents, Anthropic's hosted runtime for stateful, tool-using agents. Those examples now live in the anthropics/claude-quickstarts repository, under `managed-agents/self-hosted-sandboxes`. The new path uses hyphens where the old one used underscores:

```
https://github.com/anthropics/claude-quickstarts/tree/main/managed-agents/self-hosted-sandboxes
```

The reason for the move is the kind of code involved. The examples are runnable apps rather than notebooks, and runnable apps belong in claude-quickstarts. The claude-cookbooks repository keeps the notebook demos, so she should look there for notebooks and in claude-quickstarts for these apps.